**Four pieces of information Anthropic receives with an access token**

The token itself, its kind, its lifetime and the permission it carries: the documented success reply to a workload authorization grant contains those four items. Such grants are JWTs that Claude Managed Agents uses, in beta and by request, to get access to an MCP server. In the example, the kind is `"Bearer"`, the lifetime value is 300 and the permission is `"tickets:read"`.

```json
{
  "access_token": "eyJhbGciOiJSUzI1NiIs...",
  "token_type": "Bearer",
  "expires_in": 300,
  "scope": "tickets:read"
}
```

The matching field names are `access_token`, `token_type`, `expires_in` and `scope`.